**Q: Writing everything twice feels wasteful. Can my helper for the Anthropic Python SDK be one function that figures out whether it's being called sync or async?**

The CLAUDE.md in the anthropic-sdk-python repository rules that out. It says not to write one function that checks `inspect.isawaitable` or a mode flag.

The SDK keeps sync and async as separate classes with the same shape. `Anthropic` pairs with `AsyncAnthropic`, and `BetaFunctionTool` pairs with `BetaAsyncFunctionTool`.

You can still avoid most of the duplication. The approach CLAUDE.md prescribes is to share the pure logic and write two thin wrappers around it, one sync and one async.